To add a skill registry, drop one, or change between permissive and restrictive modes, a user of the Legal Builder Hub plugin in Anthropic's claude-for-legal repository edits an allowlist file. For a single installation, that file is `~/.claude/plugins/config/claude-for-legal/legal-builder-hub/allowlist.yaml`. In the repo itself, the file to change is `references/allowlist-default.yaml`. Adding a registry has one more route that needs no file editing:

```
/legal-builder-hub:registry-browser
```